`output_config={"effort": "low"}` takes over from `thinking={"type": "disabled"}` when Python code moves from a model such as Claude Opus 5 to Claude Opus 5.6. Effort controls how much the model thinks, so a lower level serves code that disabled thinking to save tokens. The `thinking` parameter is then omitted or set to type `"adaptive"`. The migrated Messages API call is:

```python
client.messages.create(
    model="claude-opus-5-6",
    max_tokens=16000,
    output_config={"effort": "low"},
    messages=[{"role": "user", "content": "..."}],
)
```